Streaming with `stream: true`, structured outputs, and Message Batches are the three things to check before re-sending a request to keep a cache entry warm on Claude Fable 5.2 or 5.1, or their Mythos counterparts. Each is rejected in combination with `max_tokens: 0`. A working request on these models cannot contain forced `tool_choice` or `thinking.type: "enabled"`, as both produce a 400 anyway. The restrictions are those of cache pre-warming, which the prompt cache keep-alive on the Claude API shares.